**Q: I exported `ANTHROPIC_WORKSPACE_ID` alongside my federation variables. The Anthropic SDK respects it, but the `ant` CLI seems to ignore it. Is this a bug?**

That is how the CLI behaves. When no profile is in use, `ant` does not pass `ANTHROPIC_WORKSPACE_ID` into the Workload Identity Federation (WIF) token exchange, the step that trades your identity provider's JWT for an Anthropic token.

To choose a workspace with `ant`, use a federation profile, which is a named configuration file stored at `<config_dir>/configs/<name>.json`. Set `workspace_id` in that file to the workspace's `wrkspc_...` ID, then set `ANTHROPIC_PROFILE` to the profile's name:

```bash
export ANTHROPIC_PROFILE="staging-profile"
```

With that value, the profile file is `<config_dir>/configs/staging-profile.json`.